The lifetime of the session tool runner in a TypeScript Claude Managed Agents (beta) program depends on the event loop that the developer writes. `Promise.all` awaits both. One side, `runTools()`, uses `for await (const call of runner)` and reports `call.name` for calls where `call.isError` is true. The other side sends the `user.message`, follows the stream, and has `.finally(() => runner.abort())` attached. Returning mid-turn would stop the runner, so that loop has to keep reconnecting until the turn ends. In the pattern it is named `followSession` and is called as `followSession(stop.signal)`.